**Q: sentry-autofix prerequisites on my machine?**

For the sentry-autofix quickstart in anthropics/claude-quickstarts, which runs on Claude Managed Agents, you need:

- Claude Code, for the guided setup.
- Node 22.9 or later.
- The `ant` CLI, version 1.34 or later.
- `jq`.
- Anthropic auth, either by running `ant auth login` once or with an API key from platform.claude.com, set as `ANTHROPIC_API_KEY` in `.env`.

The CLI installs through Homebrew:

```bash
brew install anthropics/tap/ant
ant auth login
```

If you choose the API key, create `.env` with `cp .env.example .env`. Beyond these local tools, the quickstart also needs a Sentry organization and a GitHub repository with a suitable ruleset and token.